A reliability engineer compares one downtime event in the maintenance record and the historian and finds them exactly an hour apart. The offset self-check in the Claude for Manufacturing plugin's `onboarding` skill reads whole-hour gaps in two ways. A whole-hour offset means a timezone declaration is wrong, or that a naive source (one with bare timestamps carrying no zone) was assigned the wrong zone. The response is to re-ask the Part 1 clock questions, timezone and whether the timestamp carries it, for that source. A whole-hour offset that matches a DST transition means a source is recording standard time year-round or converting inconsistently. That skew is recorded and flagged, and it recurs twice a year.